Marcus, a bootcamp student building his first JavaScript portfolio site, has gone through setting up a vulnerability check for his project with Claude. He is now unsure whether he has finished or whether something is still waiting on him.

The Patchstack plugin for Claude, which connects JS/Node projects to Patchstack, includes a skill called `next` for this moment. According to the plugin's Claude marketplace listing, `next` says where the project's Patchstack setup stands and names the one thing to do now.

The skill is meant for use after Patchstack setup. The listing gives examples of what the person might say at that point: "done", "next" or "what now?". Marcus can type "what now?", which is one of those cues, and `next` is the skill intended to answer with his setup's status and a single action to take.